**Got my agent created. TypeScript call to actually start a Managed Agents session?**

Use `client.beta.sessions.create()`. A session is a running instance of your agent inside an environment, so pass both IDs:

```ts
const session = await client.beta.sessions.create({
  agent: agent.id,
  environment_id: environmentId,
  async_tools: { type: "enabled" },
  title: "Hello World Session",
});
```

In this snippet, `agent` is the object returned by `client.beta.agents.create()`, and passing its ID as a string selects the latest version. `environmentId` identifies the environment, the template for provisioning the container where tools execute. The other two fields are optional. `async_tools` lets the agent keep working and reading messages while tool calls run, can be set only at creation, and changes how your client answers calls. `title` labels the session in logs and dashboards.